**Q: I want Claude Code to summarize idle conversations much earlier, at around 50,000 tokens. Can I set that?**

You can lower the threshold, but not that far. The environment variable `CLAUDE_CODE_IDLE_COMPACT_MIN_TOKENS` sets how many tokens a conversation's context must reach before idle compaction, the summarizing of a long conversation you've stepped away from, applies to it. The default is 200,000, and the value must be a positive whole number. The lowest threshold is `100000`, so anything smaller, including 50,000, is raised to `100000`. To use that minimum, add this to settings.json:

```json
{
  "env": {
    "CLAUDE_CODE_IDLE_COMPACT_MIN_TOKENS": "100000"
  }
}
```